**`ant apply` as the update path for managed resources**

`ant apply` updates a Claude Managed Agents resource that it manages when you edit the resource's file and run the command again. For an agent, the result is a new version. Anything that references the changed resource, such as a deployment naming that agent, is updated during that same run. The command is part of the Anthropic CLI and needs version 2.18.0 or later.

```sh
# after editing agents/summarizer.md
ant apply agents/summarizer.md
```